A front-end designer wants to watch her page, Claude's edits, and the conversation all at once, but she keeps flipping between views to compare them.

The Code tab in the Claude Desktop app is made of panes that fit any layout: chat, diff, browser, terminal, file, plan, tasks, and subagent, plus the iOS Simulator on macOS. She drags the browser pane by its tab, or by the handle at its top, to place it beside the chat. To give the diff more room, she drags its edge.

When a pane is no longer needed, she focuses it and presses `Cmd+\` on macOS or `Ctrl+\` on Windows to close it. The pane layout requires Claude Desktop v1.2581.0 or later.